Narrowing a poll and double-checking it are two different requests for a platform reviewing Enterprise Frontier Safeguards (EFS) Safety Cases. The filtered request can miss a case, so the check is an unfiltered list matched on `transcripts[].user_profile_id` (Java: `transcripts[].userProfileId`; PHP: `transcripts[].userProfileID`; C#, Go: `Transcripts[].UserProfileID`). The narrowed request passes the customer's user profile ID in a query parameter, written `userProfileId` in Java, `userProfileID` in PHP, `UserProfileID` in C# and Go, and otherwise `user_profile_id`.